**Commit message: fix normalization of Claude button coordinates in the screenshot labeler (Python)**

The labeler stores UI element boxes as fractions of width and height. Input is 1920×1080 screenshots, sent unresized to a standard-resolution-tier Claude model. This commit makes three corrections.

**Prompt.** It requested box coordinates between `0` and `1000`. Claude does not work well with normalized coordinates and does best with absolute pixels, so the prompt now asks for `[x1, y1, x2, y2]` in pixel coordinates, and division happens in our code.

**Resized dimensions.** An earlier draft assumed 1568×882, obtained by scaling the long side to the 1,568 px edge limit. Claude picks the largest aspect-preserving size that meets both the edge limit and the visual token limit, which for these screenshots is 1456×819. Other input sizes should be computed with Anthropic's reference resize implementation.

**Padding.** Claude pads every image, resized or not, on the bottom and right up to the next multiple of 28 px. Here 1456 is already a multiple and 819 becomes 840. The padding is empty, and content occupies only the resized region, so the divisor must be the resized size.

```python
RESIZED_W, RESIZED_H = 1456, 819   # not the padded 1456, 840

def normalize(box):
    x1, y1, x2, y2 = box
    return [x1 / RESIZED_W, y1 / RESIZED_H, x2 / RESIZED_W, y2 / RESIZED_H]
```

Dividing by 840 would report the bottom of the screen at 0.975 instead of 1.0, a small scale error on every y value.

**Verification.** UI element location is a task Claude's region labeling suits, but its spatial reasoning has limits. Draw the boxes over a handful of screenshots and inspect them before running the full set.